**Q: Weird one. I'm a developer, and my Claude Code mod was adding tools just fine until our admin changed something about MCP servers in the Enterprise Admin Console. Could those two things be related?**

They can be. If your administrator added an `allowedMcpServers` list to the JSON on the console's **Claude Code** page, that explains it. While the JSON has `allowedMcpServers`, a developer's mod can't add tools in Claude Code.

Administrators add this list, for example, to keep a particular local MCP server running while the **Allow local MCP servers** switch is off. The restriction on mods comes with the list being present in the JSON, so ask your administrator whether it's set.